According to the nextflow-development skill's troubleshooting reference, a file in the bio-research plugin of Anthropic's knowledge-work-plugins repository, high duplicates in an nf-core ATAC-seq run are normal for low-input samples. It states that the pipeline removes duplicates by default, and it adds that deeper sequencing is something to consider.